`${CLAUDE_PROJECT_DIR}` does not move when Claude enters a worktree partway through a Claude Code session. The placeholder keeps pointing at the directory the session started in. A hook whose command is `${CLAUDE_PROJECT_DIR}/.claude/hooks/check-style.sh` therefore keeps running the script from that starting directory. The worktree path reaches hooks another way, through the `cwd` field of the hook's input JSON. Starting the session with the `--worktree` flag is a different case, because the worktree is then the starting directory.